**Get, Update and Delete Workspace Member**

Get Workspace Member, Update Workspace Member and Delete Workspace Member are three Claude API Organization endpoints for an individual workspace member. They use one path, which contains both a `workspace_id` and a `user_id`, and the HTTP method selects the action. `GET` retrieves the member, `POST` updates the member, and `DELETE` deletes the workspace member.

```
GET    /v1/organizations/workspaces/{workspace_id}/members/{user_id}
POST   /v1/organizations/workspaces/{workspace_id}/members/{user_id}
DELETE /v1/organizations/workspaces/{workspace_id}/members/{user_id}
```